Two lawyers sharing a small practice are discussing their setup. One asks whether Claude might look into one engagement's files while working on another, and whether it could alter their files before they have seen the change.

The matter-workspace skill of the ai-governance-legal plugin, in Anthropic's claude-for-legal repository, addresses both questions. It manages matter workspaces, each holding one client's or engagement's context. On reading, the skill tells Claude never to read across matters unless `Cross-matter context` is `on` in the practice-level CLAUDE.md, the practice profile kept at this path:

```
~/.claude/plugins/config/claude-for-legal/ai-governance-legal/CLAUDE.md
```

The skill's purpose is that context from one matter must not leak into another. On writing, its instructions end with "Show the user what changed and confirm before writing." The lawyers can check the first point by looking up that setting in the file.